Rendering a Claude Managed Agents reply incrementally, through `event_start` and `event_delta` preview events, is a beta capability regardless of model. No model offers event deltas outside the beta. Requests therefore have to carry a beta header, the mechanism that unlocks features not yet in the standard API. For Managed Agents and its event deltas, the header value to send is `managed-agents-2026-04-01`.